**Answering tool calls in the Claude Messages API**

When Claude decides to use a tool, its reply contains a `tool_use` content block with a `name`, an `input` and an `id`. Parallel tool use is on unless you set `disable_parallel_tool_use`, so one assistant turn may hold a single `tool_use` block or several. A client should be written for both cases.

The Claude Cookbook notebook "Encouraging parallel tool calls with a batch tool" (published March 5, 2025) gathers the calls with a filter in the Python SDK, which works for any count:

```python
tool_calls = [block for block in response.content if block.type == "tool_use"]
```

Continuing the conversation then takes two additions to the message history, in a fixed order. First comes Claude's own reply, appended whole and not trimmed down to the tool calls:

```python
MESSAGES.append({"role": "assistant", "content": response.content})
```

Second comes one message with `"role": "user"`. Its content is a list with one `tool_result` block for every `tool_use` block in the turn. If Claude asked for both the weather and the time, both results travel together in that one list.

A `tool_result` block has three fields in this pattern:

- `"type"` is the string `"tool_result"`.
- `"tool_use_id"` is the `id` of the `tool_use` block being answered, which pairs each output with its call.
- `"content"` is the output that your tool produced.

For a weather call held in the variable `tool_call`, the block looks like this:

```python
{
    "type": "tool_result",
    "tool_use_id": tool_call.id,
    "content": "The weather in San Francisco, CA is 72 degrees and sunny.",
}
```

With both messages in place, the client sends the updated history in a new request.